**Q: `us` and `global` both map to American locations, so one bucket should do for both under EFS, right?**

No, they need two buckets in two different locations. In Enterprise Frontier Safeguards (EFS, in beta) on Claude models on Google Cloud (Google managed), a region means a group of endpoints, and every region you use requires its own bucket in a fixed place:

| Region | Endpoints | Bucket location |
| --- | --- | --- |
| `global` | Global | `us-east4` |
| `us` | US multi-region | `us-west3` |
| `eu` | EU multi-region | `europe-west4` |

Using US multi-region plus Global therefore means one bucket in `us-west3` and another in `us-east4`. A bucket's location can't be changed later. If you want a regional endpoint, speak to your Anthropic account team first.